One of Yusuf's warehouse pickers forgot to clock out on Tuesday. Yusuf remembers locking up with her at 5:30 PM and wants the record in Gusto fixed before payday.

The payroll-prep skill in Anthropic's Small Business plugin covers this case. A missing punch that the owner fills in is written to Gusto with the `record_time` tool, under two conditions. Claude uses only times the owner has stated, so it does not supply its own guess at when the picker left. The times are also shown to the owner first, before anything is written. Yusuf states 5:30 PM, Claude shows him that time for Tuesday's clock-out, and only afterward is the punch written with `record_time`.